**List spend limits in the Anthropic C# SDK**

The list spend limits endpoint was added to the Anthropic C# SDK in version 12.53.0 (2026-09-30). Version 12.57.0 (2026-10-14) began returning a Console organization's usage-tier spend cap as a spend limit that is read-only. Version 13.0.0 (2026-10-21) then extended list spend limits with a `workspace_id` filter and with the `usage_tier` scope type.